Dr. Nakamura's oncology research group has a large set of H&E pathology slides from a study. To her they are pictures: she can look at them one by one, but she cannot put a question to the whole collection the way she can with a table of lab values.

The Owkin connector, offered with Claude for Life Sciences, is aimed at this problem. It powers Pathology Explorer, an Owkin AI agent that transforms H&E pathology slides into queryable insights. Like the other life sciences connectors, it links Claude directly to an outside platform so that data can be queried using natural language.

Pathology Explorer is meant for drug discovery and development and for clinical research. That covers Dr. Nakamura's study, and also a colleague in drug development who wants to question slide data about a candidate therapy.